**I've always answered every `tool_use` immediately. What happens in my loop once Claude issues a `wait`?**

You hold off. With async tools on the Claude API, suppose `run_tests` takes 4 minutes and you've answered its call, `toolu_01`, with `"status": "running"`. Claude then calls the wait tool:

```json
{ "type": "tool_use", "id": "toolu_02", "name": "wait", "input": {} }
```

Leave that call unanswered until the tests finish. Then send a single `user` message holding two results, one for `wait` and a second result for `run_tests` with the outcome:

```json
{
  "role": "user",
  "content": [
    { "type": "tool_result", "tool_use_id": "toolu_02", "content": "A result arrived." },
    {
      "type": "tool_result",
      "tool_use_id": "toolu_01",
      "content": "227 passed, 1 failed: test_login"
    }
  ]
}
```

If you set `max_wait_seconds` on the wait tool, applying that limit is your application's job, because the API doesn't enforce it.